**Order of operations for files and tools in a self-hosted sandbox**

Files come first and tools come second. If a Claude Managed Agents session (beta) depends on a CSV from S3 or a repository at a certain commit, that content has to be present by the time the agent's first tool executes in your self-hosted sandbox. The place to put it is the working directory, and the step that puts it there is staging, the last of the three steps after passing and reading the session's `metadata`.